Lena has checked the meeting's passcode three times, and it is right. Still, the book club site she is building refuses to let her in and reports a password error. She had copied her join code from an example written for the other way of embedding meetings.

The Zoom Meeting SDK for Web has two views, Client View and Component View, and they spell the password parameter differently. The troubleshooting guide in the Zoom plugin for Claude warns that the wrong spelling makes a join fail with a password error even when the password is correct. Client View's `ZoomMtg.join()` takes `passWord` with a capital W, while Component View's `client.join()` takes lowercase `password`:

```javascript
// Client View - capital W
ZoomMtg.join({
  passWord: 'meeting123',
});

// Component View - lowercase
client.join({
  password: 'meeting123',
});
```

Lena's code calls `ZoomMtg.join()`, so she changes the key to `passWord`.